**Keeping track of important mail that gets archived**

Archiving a message from an important sender can produce a `priority: "low"` notification in the email-agent demo (`anthropics/claude-agent-sdk-demos`). A listener, which is an event-driven TypeScript script, receives the archived `Email` and a `ListenerContext`. In the demo's example, the handler returns at once if `email.from` lacks "important-sender.com"; otherwise it reports the subject through `context.notify`. The example's id is `track_archived`, and its trigger is the `email_archived` event.

```typescript
export const config: ListenerConfig = {
  id: "track_archived",
  name: "Track Archived Emails",
  enabled: true,
  event: "email_archived"
};
```